Knowing which Zoom SDK an app uses comes before any other preflight step for a Video SDK web integration. The app should be a Video SDK custom session flow for Web, as opposed to the Meeting SDK, and its UI and state should follow session events instead of meeting semantics. A wrapper platform also needs checks that its JS/native bridge stays synchronized. The Zoom plugin for Claude lists these items as step 1, "Confirm Integration Surface", of its "Video SDK Web 5-Minute Preflight Runbook".